The plugin-dev frontmatter reference gives four best practices for the `model` field, which chooses the Claude model that executes a Claude Code slash command. It says to omit the field unless there is a specific need, to use `haiku` for speed when possible, to reserve `opus` for genuinely complex tasks, and to test with different models to find the right balance.

```yaml
model: haiku    # Fast, efficient for simple tasks
```